Granting or withholding built-in tools happens in the request that creates the agent. With Claude Managed Agents, a beta selected by the header `anthropic-beta: managed-agents-2026-04-01`, that request is `POST https://api.anthropic.com/v1/agents`. Its body carries an array named `tools`, and the built-in toolset is one object in that array, recognized by the type string `agent_toolset_20260401`. A coding assistant on `claude-opus-5-6` and a more restricted agent on the same model both use this object, with different settings inside it.

```json
{
  "type": "agent_toolset_20260401",
  "default_config": { "enabled": true },
  "configs": [
    { "name": "web_fetch", "enabled": false },
    { "name": "web_search", "enabled": false }
  ]
}
```